**Q: I administer Claude Code through more than one layer of managed settings. I recall a bug where `allowManagedDomainsOnly` could be ignored entirely. Was that real?**

It was real, and Claude Code 2.1.126 fixed it. Anthropic's changelog labels the fix as a security item. The bug affected two settings, `allowManagedDomainsOnly` and `allowManagedReadPathsOnly`. Both were ignored under one specific condition: a managed-settings source with higher priority lacked a `sandbox` block. If your layered setup matches that description, where the higher-priority managed settings have no `sandbox` block, 2.1.126 is the release in which that gap stopped causing the two settings to be ignored.